# Worked example: choosing Claude Tag connections for sales and marketing

A company uses Claude Tag, which is Claude in Slack, and an admin is deciding which tools to link for a sales channel and a marketing channel. A linked tool is called a connection. Connections fall into six categories:

- Go-to-market: Salesforce, HubSpot, Gong
- Knowledge and docs: Google Drive, Notion, Confluence
- Data warehouse: BigQuery, Snowflake
- Issue tracking: Linear, Jira, Asana
- Monitoring: Datadog, Sentry, PagerDuty
- Code: GitHub

The company runs HubSpot, Notion and Snowflake.

**Sales channel.** The team wants account questions answered in the thread, a brief before each call and a weekly pipeline digest. Those outputs make up the *Pull deal and account state* use case for sales and customer success, which needs Salesforce, HubSpot or Gong. The admin links HubSpot, and one go-to-market connection is enough.

**Marketing channel.** Marketers want four things from Claude: answers to policy questions from team docs, drafts based on campaign threads, checks on lead state and a weekly metrics digest. What must be connected varies by recipe. The marketing use case calls for HubSpot or Salesforce, plus Google Drive, Notion or Confluence, and the metrics digest calls for BigQuery or Snowflake. The admin links HubSpot, Notion and Snowflake, which spans three categories.

**A variation.** Suppose Gong were the company's only go-to-market tool. The sales channel would still have what it needs, since Gong is one of its three options. The marketing use case names only HubSpot or Salesforce from that category, so Gong would not fill that slot.